Event deltas, the incremental text previews in the Claude Managed Agents beta, go only to the stream connection that opted in with the `event_deltas[]` query parameter, and only while that connection is open. The rule is the same for the session-level stream (`GET /v1/sessions/{session_id}/events/stream`) and for every session thread stream (`GET /v1/sessions/{session_id}/threads/{thread_id}/stream`). Reconnecting does not replay them, and the API offers no way to request missed deltas again.